**Q: EKS node group, own launch template, Claude Managed Agents sandboxes. How do I block pods from reaching node ports?**

On sandbox nodes whose boot you control, which covers your setup and self-run Kubernetes, run this at every boot before the kubelet starts:

```sh
for tables in iptables ip6tables; do
  $tables -w -t mangle -I PREROUTING 1 -i eni+ -m addrtype --dst-type LOCAL -m conntrack --ctstate NEW -j DROP
  $tables -w -I INPUT 1 -i eni+ -m conntrack --ctstate NEW -j DROP
done
```

A systemd unit installed by the node's user data works. Make the kubelet's start depend on that unit, so that a node without the rules runs no sandbox. `eni+` matches the host side of every pod's interface under the AWS VPC CNI. Other network plugins use another prefix, which `ip link` on a node shows. Install the IPv6 pair even on an IPv4 cluster, because pod interfaces have link-local IPv6 addresses. NodeLocal DNSCache and kube-proxy in IPVS mode need narrow accept rules ahead of these.